Consider a job that reads 2 million tokens and writes 1 million tokens. At $10 per million input tokens and $50 per million output tokens, the base charge is $20 plus $50, or $70. Submitted through the Batch API, which takes 50% off input and output alike, the identical token counts come to $35. Those are the prices of Claude Fable 5, the legacy Fable model on Claude Platform with the Claude API ID `claude-fable-5`.